**`ccr_agent_proxy_credential_rotated`: new `id` or the same one**

`ccr_agent_proxy_credential_rotated` is an Activity Feed event for a replaced secret on a Claude Tag credential, and it covers two situations. When a person enters a secret in claude.ai, the credential receives a new `id`. When an `oauth2_authorization_code` credential is signed in or renewed automatically, the `id` is unchanged and the event has no Bundle ID. A replacement sent through the Claude Tag API (beta, Claude Enterprise organizations only) uses a different event, `ccr_agent_proxy_credential_updated`, and leaves the `id` as it was.